Embat is a plugin listed in the Claude marketplace, at claude.com/marketplace/plugins/embat. Its listing sums up the plugin in one line: "Ask Embat about cash, debt, payments, and accounting." A user puts questions on those four subjects to Embat from within Claude, and the marketplace page carries an "Add to Claude" link for the plugin.